`ListenerConfig` is the TypeScript type of the `config` export in a listener file of the email-agent demo (anthropics/claude-agent-sdk-demos). The example in the demo's UI State and Components Specification sets five properties: `id`, `name`, `description`, `enabled` and `event`. That example is the Finance Email Tracker, a listener that automatically tracks expenses and income from emails. It is enabled and tied to the `email_received` event.

```typescript
export const config: ListenerConfig = {
  id: "finance_email_tracker",
  name: "Finance Email Tracker",
  description: "Automatically tracks expenses and income from emails",
  enabled: true,
  event: "email_received"
};
```